`src/Directory.Build.props` in the Anthropic C# SDK (anthropics/anthropic-sdk-csharp) supplies settings such as target frameworks, `LangVersion` and `ImplicitUsings`. Several projects override those values, so CLAUDE.md tells contributors to follow the project they are working in rather than assume. `ImplicitUsings` is the example it gives: off in `Anthropic`, on in most platform packages and the examples. Two rules hold throughout `src/`: warnings are treated as errors, and nullable reference types are on.